**Archive vs. delete for a Claude Managed Agents session: what's the difference?**

*I assume archive is the safe option that I can undo later, and delete is the final one?*

Only half of that is right, because neither action can be undone. Archiving a Managed Agents session makes it read-only, and there is no unarchive. Deleting removes the session permanently. The SDK client calls look like this:

```
client.beta.sessions.archive(sessionId)
client.beta.sessions.delete(sessionId)
```

Both methods sit under the client's `beta` namespace. Choose `archive` when you accept that the session stays read-only for good, and choose `delete` when you want it gone. If you are unsure, call neither one, since a session left in place remains a debugging record in the Console session viewer.